A 400 error from Amazon Bedrock's `bedrock-runtime` endpoint can occur when a Claude 4.6 or earlier model, such as Claude Opus 4.6 or Claude Haiku 4.5, receives the header `thinking-display-titles-2026-12-01`. In that case, drop the header and set `thinking.display` to something other than `"titles"`. The header enables thinking titles, status lines sent during reasoning. Their beta spans Amazon Bedrock, the Claude API, Microsoft Foundry, Claude Platform on AWS, and both the Google managed and Anthropic managed forms of Claude Models on Google Cloud.